**An unfamiliar status when resuming a busy agent**

After an upgrade, Ingrid's workflow monitor began flagging an unknown status in its logs. It appeared whenever the main agent tried to continue with a helper agent that had not yet finished its earlier task. Her monitor reads tool results from the Claude Agent SDK for TypeScript and treats anything unrecognized as a failure.

The status is `queued_to_running`. Version 0.2.75 of the SDK added it to `AgentToolOutput`, the output type of the Agent tool. It is returned in one specific case: when `Agent({resume})` targets an agent that is still running.

Ingrid should add `queued_to_running` to the statuses that her monitor recognizes and label it as a resume call aimed at a still-running agent. Any code that branches on the Agent tool's status under version 0.2.75 or later needs to handle this value.